"BigQuery: Advanced analytical insights for agents" is the tagline of a Claude marketplace entry on claude.com. Someone who wants to add BigQuery to Claude will find that entry at the address claude.com/marketplace/plugins/bigquery-connector, where the integration appears under the name Google Cloud BigQuery together with a link labeled "Add to Claude."